Claude Fable 5.2, the current Fable model, differs from the legacy Claude Fable 5 in price and in knowledge cutoff. It costs $8 per million input tokens and $40 per million output tokens, against $10 and $50 for Claude Fable 5. Its reliable knowledge cutoff is June 2026, compared with January 2026. Four specifications are the same on both models: a 1M-token context window, 128K max output tokens, adaptive thinking that is always on, and `high` as the default effort on the Claude API.